`plant_setup.py put` is the command that Claude for Manufacturing skills use to change one block, or one entry in a block, on the Open work page:

```
python3 -I <this skill's folder>/../../shared/scripts/plant_setup.py put --block "<block>" --entry <reference or event id> --text-file <file holding the new text> [--company "<company>"] --by <skill>
```

Adding `--remove` drops the entry. Every other block and file is left byte for byte, and the page is saved in the same turn. The write needs no approval gate, because the page is the person's working record and not plant configuration. The gates inside each workflow are unchanged.